Logs, warnings, and errors from a webpage can be handed to Claude as text, one entry on each line, limited to what piled up after that tab was last read. In the Claude API's browser use tool (`browser_toolset_20260801`), the member tool that does this is `read_console`. Requests the tab made are reported in the same line-per-entry way, each showing method, URL, status, MIME type, and timing, by the member `read_network`. Neither is offered to Claude by default: both are optional members, which your application enables only when its browser automation implements them and the task needs them.